**Q: Quick one. What content goes over the wire when a self-hosted Claude Managed Agents server calls the model? Only the newest user message?**

More than that. Every model call carries the conversation so far, which includes prompts, tool inputs, and tool results. It goes to the inference provider, the service that answers the server's model calls (the Claude API by default).

As an example, suppose an agent runs a shell command that prints a configuration file. The command is a tool input and the printed text is a tool result, so both are part of the conversation that later model calls carry, even though the command ran in a sandbox that you operate.